A product manager studying how companies pick an AI model wants one documented example of the criteria and the test. Binti, a child welfare technology company, offers one in Anthropic's customer case study.

Binti needed an AI partner that could handle sensitive family data securely. Its requirements were HIPAA compliance, SOC 2 certification, and guarantees against training on client data. To compare candidates, Binti evaluated multiple AI models using mock family interviews. According to the case study, it chose Claude because Claude excelled at both security and appropriate boundaries in that evaluation.

Felicia Curcuru, Binti's co-founder and CEO, explained the security side this way: "Anthropic prioritizes security and trust above everything else. They don't train on our data and made HIPAA compliance straightforward."